`verify-sandbox`, part of the openshell-policy reference in anthropics/claude-quickstarts, proves the policy that the NVIDIA OpenShell gateway reports for a Claude Managed Agents session's sandbox. It is the control against a person who holds the gateway certificate and approves a rule by hand: it catches the rule at the session's next work item. Until then the rule is live.